**Got the sandbox name from my cluster. Which container do I exec into to save its files before the self-hosted Claude Managed Agents restore wipes them?**

Use the `worker` container. Run `tar` inside it and redirect the stream to a local file:

```bash
SANDBOX=<sandbox-name>
kubectl -n cma exec "$SANDBOX" -c worker -- tar -C /workspace -cf - . > "$SANDBOX.tar"
```

Replace `cma` with the environment's namespace. The command packs the whole `/workspace` directory into an archive named after the sandbox. If `kubectl` finds no pod, copy the files through a temporary pod instead. Afterward, check the listing with `tar -tf`, and treat the contents as untrusted because an agent wrote them: unpack in an empty directory and don't run `git` there.